# Lab Exercise: Reading the Block Trace of a Claude Research Agent

A developer logs the block types of each response in a tool loop on the Claude API. This trace comes from a run with adaptive thinking.

```text
User:      Which supplier shipped late most often?
Assistant: [thinking] [text: Pulling shipments.] [tool_use: list_shipments]
User:      [tool_result: 214 rows]
Assistant: [thinking] [tool_use: get_supplier]
```

**The first `thinking` block.** Adaptive thinking precedes the first call when the request warrants it. Deprecated extended thinking would always be present at this spot. `"between_tools"` would supply no reasoning, and `"disabled"` would supply nothing.

**The remark.** "Pulling shipments." is a comment ahead of a call, logged here as `text`. Some models deliver that comment as a progress update within a `thinking` block.

**The second `thinking` block.** Any model with adaptive thinking can reason after a tool result if the result calls for it. Extended thinking does so only with a beta. Under `"between_tools"` the log would show no reasoning, though progress updates come back with text, and `"disabled"` would again show none.

**The second call.** Chaining doesn't depend on interleaved thinking, which only changes where thinking blocks fall. Interleaving covers client tools and server tools alike, and with server tools one response can have thinking blocks between its calls.

**Where between-call reasoning goes.** It is always in thinking blocks on Claude Fable 5.2, 5.1, and 5; Claude Mythos 5.2, 5.1, 5, and Mythos Preview; Claude Opus 5.6, 5.5, 5, 4.8, and 4.7; and Claude Sonnet 5.6 and 5.5.